The older Intuit QuickBooks connector for Claude remains usable until it stops working in January 2027, according to the Claude changelog of December 7, 2026. Until then, users can still send invoices, estimates and payment links with it. They can also use it to get reports, bills, customers, payroll and loan details.